Seven skills and a single MCP connector pointing at mcp.masnet.com make up one Claude marketplace plugin for Chilean public procurement. Each workflow is taught by a skill: first steps (masnet-primeros-pasos), tenders (masnet-licitaciones), tender documents and the KIM assistant (masnet-bases-y-kim), market and prices (masnet-mercado-y-precios), purchase orders (masnet-ordenes-de-compra), actions and proposals (masnet-acciones-y-propuestas) and configuration (masnet-configuracion). The package that holds them is Masnet.